**Q: Minimum versions for the Sentry autofix quickstart?**

The Sentry autofix quickstart in `anthropics/claude-quickstarts`, which fixes Sentry errors with Claude Managed Agents sessions, needs `@anthropic-ai/sdk` 0.125.0 or later, the `jq` command-line tool, and the `ant` CLI at 1.34 or later. The `ant` floor has a specific reason: 1.34 is the first release whose `ant apply` command manages vaults. The quickstart depends on that, because its setup script uses `ant apply` to create or update the vault that holds the Sentry MCP credential, along with the agent and the environment.